Panther's outlook, as founder Jack Naglieri stated it in Anthropic's case study, centers on a multi-agent security monitoring platform. Panther believes such a platform can reduce the overall mental load of running a security operations program while improving alert quality, triage time and the proactive identification of suspicious patterns across an enterprise. At the time of the case study, Panther planned to incorporate Claude into more vertical use cases in the security team, including rule writing.